The mail account for a wind farm operator's inspection-report agents exists, but the administrator who holds its password is away until Monday. The developer considers entering the account name today and adding the secret later.

That leaves a self-hosted Claude Managed Agents server with half its SMTP credentials. `mail.username`, the name used to sign in to the SMTP server, and `mail.password` are set together or not at all. With just one of them, whichever it is, the server can't send email, and in some cases it also doesn't start.

Waiting until Monday and making both changes before one restart avoids this. On Docker Compose, `username: mailer` goes under `mail` in the settings file, and the password goes in `.env`:

```text
CMA_MAIL__PASSWORD='your-password'
```

Leaving both unset is the right setup for an SMTP server that needs no sign-in.